While reviewing a colleague's pull request, Marisol notices that the Claude Code plugin's main settings file needs to point to two other configuration files, and she isn't sure how those pointers are usually written.

A reference case is the advanced example in the plugin-structure skill, from the plugin-dev plugin in Anthropic's anthropics/claude-plugins-official repository. The manifest of its sample plugin enterprise-devops, `plugin.json`, names the hook configuration and the MCP server configuration with plain string paths:

```json
"hooks": "./hooks/hooks.json",
"mcpServers": "./.mcp.json"
```

Each of these two fields is a single string, whereas `commands` and `agents` in the same manifest are arrays of directory paths. Every component path in that manifest is relative and begins with `./`, for example `./commands/ci` and `./agents/specialized`. Marisol can compare her colleague's paths against that form.